**Why a speed or spending goal needs a scope decision**

Cutting a Claude app's latency or cost per request while quality holds usually depends most on settings of the API request. If nobody has said whether those settings may change, the loop's largest options sit in an undefined state. The `/claude-api hillclimb` workflow, which runs an eval, changes the app and runs the eval again, therefore has the user rule them in or out explicitly before the rounds begin. The settings in question are model choice and the API parameters `effort`, `max_tokens` and caching.